**Q: Cheat sheet, please: ways to construct the Claude client in TypeScript, and when to use each?**

Configuration goes through the `Anthropic` constructor of the Claude API TypeScript SDK, and three forms cover these cases:

```typescript
import Anthropic from "@anthropic-ai/sdk";

const fromEnv = new Anthropic();

const withKey = new Anthropic({ apiKey: "your-api-key" });

const withWorkspace = new Anthropic({
  defaultHeaders: { "anthropic-workspace-id": "wrkspc_..." },
});
```

With no arguments, the client resolves credentials from the environment, which is the preferred choice for local development. Pass `apiKey` only when you must inject one specific key. Set the `anthropic-workspace-id` entry in `defaultHeaders` when your key is not scoped to a single workspace.